The ZDR offering for Claude Code on Claude Enterprise is distinct from legacy zero data retention (Legacy ZDR), the arrangement used with the Claude API. Only qualified accounts on Claude Enterprise can get it, and Anthropic has to enable it separately. It is also the sole exception to a general rule: the Claude Teams and Claude Enterprise product interfaces are otherwise not ZDR-eligible. Its documentation, at https://code.claude.com/docs/en/zero-data-retention, applies to Claude Enterprise organizations only.